A developer's offboarding script lost its network connection midway through disabling a contractor project's link between an outside identity provider and Anthropic. She doesn't know whether the request went through, and she is about to add a lookup step so the script never sends it twice.

That guard is unnecessary. The Claude API's Archive Federation Rule endpoint, `POST /v1/organizations/federation_rules/{federation_rule_id}/archive`, is idempotent, meaning a repeated call leaves the same result as the first. A federation rule is the authorization rule binding an external OIDC identity to Anthropic, and archiving one that is already archived returns the rule with its original `archived_at` timestamp. She can simply retry with her `org:admin` OAuth access token (Admin API keys are not accepted), and `archived_at` will still show when the rule was first archived.